**Good news, Anthropic approved us for ZDR on Amazon Bedrock! That means all the customers on that AWS account qualify, right?**

It doesn't. The approval concerns the AWS account only, and it carries no verdict on any end customer (a customer of yours whose requests you run). Eligibility for zero data retention (ZDR) is a separate check, and not every end customer passes it. Having a user profile doesn't make a customer eligible either.

Before you opt in, get the list of eligible end customers, mark each eligible one, and move the traffic of everyone else to an AWS account that won't be opted in. Only when no ineligible traffic remains should you opt in, because ZDR then covers everything the account sends to the models in AWS's program.